# How to add web search to a Messages API request in Python

The web search tool lets Claude look up current web content and answer with cited sources. Your organization has it switched on unless an administrator turned it off in the Claude Console at platform.claude.com/settings/capabilities. The same administrator can also narrow the set of domains the tool searches.

**Step 1. Describe the tool.** A definition needs two fields: a versioned `type`, such as `web_search_20250305` for basic search, and `"name": "web_search"`.

**Step 2. Put it in the `tools` array.** With the Anthropic Python SDK and the model `claude-opus-5-6`:

```python
import anthropic

client = anthropic.Anthropic()

response = client.messages.create(
    model="claude-opus-5-6",
    max_tokens=4096,
    messages=[{"role": "user", "content": "What's the weather in NYC?"}],
    tools=[{"type": "web_search_20250305", "name": "web_search", "max_uses": 5}],
)
print(response)
```

**Step 3. Add optional settings to the same tool object.**

| Parameter | Purpose |
|---|---|
| `max_uses` | Caps the number of searches |
| `allowed_domains` | Includes results only from the listed domains |
| `blocked_domains` | Never includes results from the listed domains |
| `user_location` | Localizes results |

Choose one of the two domain lists; they cannot be combined.

**Step 4. Size `max_uses` for the question.** The cap covers a single turn, and a search that fails still uses up one of the allowed attempts. A lookup of one fact, such as the weather question above, typically takes 1–3 searches, so 5 leaves some room. Research that compares options or covers many entities can take 10 or more searches and needs a higher value.